**Q: Our studio is winding down and cancelling Claude Team. Can we stash the leftover API credits for a project next year, or do they vanish on cancellation?**

Neither happens. Cancelling doesn't wipe the API credits already in your linked Claude Console organization; they stay usable until they expire. They can't be saved for next year, though, because included credits expire at the end of each billing cycle (monthly on annual plans) and don't roll over. The Console Billing page lists the expiry date under **Promotional credits**.

New credits stop when the plan ends. The same rule covers Max, Ultra, and Team plans in three situations: cancelling, receiving a refund, or downgrading to a plan that isn't eligible, such as Free or Pro.